**Three model IDs in a comic shop's config file**

A comic-book shop's inventory assistant uses `claude-haiku-4-5-20251001` to tag new arrivals, `claude-sonnet-4-6` to write listings and `claude-opus-4-7` to appraise collections. Its developer wants to drop the home-made agent loop without changing models at the same time.

Claude Managed Agents (beta) supports all three. The supported models in these families are:

- **Opus:** `claude-opus-5-6`, `claude-opus-5-5`, `claude-opus-5`, `claude-opus-4-8`, `claude-opus-4-7`, `claude-opus-4-6`, `claude-opus-4-5-20251101`
- **Sonnet:** `claude-sonnet-5-6`, `claude-sonnet-5-5`, `claude-sonnet-5`, `claude-sonnet-4-6`
- **Haiku:** `claude-haiku-5-5`, `claude-haiku-4-5-20251001`

The model is set on the agent definition, so each job becomes an agent with its existing ID. In Python, the tagging agent looks like this:

```python
agent = client.beta.agents.create(
    name="Arrival Tagger",
    model="claude-haiku-4-5-20251001",
    tools=[{"type": "agent_toolset_20260401"}],
)
```

Two of the listed IDs, `claude-opus-4-5-20251101` and `claude-haiku-4-5-20251001`, include a date suffix.